**Supplying a Claude API key to a LlamaIndex notebook**

The document agents in the Claude Cookbook's multi-document agents recipe (March 2, 2024) send requests to the Claude API, so the Python notebook has to provide a key. It does not pass the key as an argument when it constructs the LlamaIndex `Anthropic` LLM. The key goes into the process environment instead: after `import os`, the line `os.environ["ANTHROPIC_API_KEY"] = "YOUR Claude API KEY"` stores it, with a real key substituted for the placeholder. The variable's name is `ANTHROPIC_API_KEY`.